**Implementing UI logic and user interaction in XAF**

In a DevExpress eXpressApp Framework (XAF) application, UI logic and user interaction are implemented through Controllers and Actions. A developer working on them meets `WindowController`, `ViewController`, and the generic `ObjectViewController<ViewType,ObjectType>`, plus lifecycle stages that include `Activated` and `Deactivated`. The Claude marketplace plugin Dx Xaf gathers these topics in its `devexpress-xaf-controllers` skill.